**Putting a pending normalization first**

A user deciding whether `4471B` should be matched to `PN-4471-B` needs the exact pair, the reason for the proposal and its limits, the affected rows and quantities, the effect of each answer, and the reply expected. Claude for Manufacturing's `data-consolidate` skill gathers these above the sources and details, while the full report keeps every section it had. Orphans, duplicates and missing units have no automatic fix, so they stay outside and remain open after an approval. Each normalization awaiting a yes gets one such bold block, headed **DECISION REQUIRED: APPROVE OR REJECT**.